An advisor has an estate review with a retired couple on Thursday. She knows they signed estate documents, but she cannot say whether their accounts were ever arranged to match them. The estate-and-tax-brief skill in Anthropic's Claude for Financial Advisors plugin, published in the GitHub repository anthropics/claude-for-financial-advisors, addresses that question. A skill here is a set of plain written instructions that Claude follows. This one prepares a meeting-ready estate and tax brief for a household, and its aim is to give the advisor a clear read on whether the household's accounts are actually set up the way its estate plan intends. The plugin offers workflows for Claude Cowork that draw live data from the firm's tools through third-party connectors. It is described as educational and operational support for advisors, not investment, legal, or tax advice.